**The diff between two of my requests has dozens of tiny `changed at char N` lines in all kinds of blocks. Where does noise like that come from?**

That spread usually means a lossy round trip through your app's own message model. Claude API preserved thinking checks that the conversation before a replayed `thinking` block is unchanged, and it diagnoses this case as pattern `reserialized`, kind `blocks_modified`. The differences are small: interior whitespace, number formatting, coerced keys, trimmed text. Search your code for `from_dict`/`to_dict` conversions, JSON re-encoding of the history, and `.strip()` calls on content.

The fix is architectural. Persist the wire JSON of the conversation and replay that on each request. Never rebuild `messages` from domain objects.